**Making a file available to every chat in a Claude project**

Suppose several chats in one project all need the same style guide or code snippet. Upload it once to the project itself: open the project's main page, look to the right side, and click "+" to add the document, text file or snippet. That area is the project knowledge base, and Claude draws on its contents as context in every chat that belongs to the project.